**`deployment_id` in Unpause Deployment**

`deployment_id` is the single path parameter of Unpause Deployment, the beta Claude API endpoint that unpauses a Managed Agents deployment. Its type is string, and it holds the unique identifier of the deployment to unpause. It sits between `deployments` and `unpause` in the route:

```
POST /v1/deployments/{deployment_id}/unpause
```

Deployment identifiers look like `depl_011CZkZcDH3vPqd7xnEfwTai`, the ID in Anthropic's example response. A deployment here means a configured instance of an agent.